**How long must retained messages stay?**

Messages that you kept because an async tool call was last marked `status: "running"` at compaction time don't have to stay forever. Wait for a later block that contains a summary and has no call running at it, then remove everything before that block. A block whose `content` is `null` doesn't qualify, since the API ignores it and compacts nothing. Expect one side effect: `tool_addition` and `tool_removal` blocks in the removed range are undone. On the Claude Messages API, these are the `compaction` blocks of threshold compaction (`compact_20260112`).